Not every URL serves a webpage or a PDF; some return an archive such as a ZIP file. For content of that kind, the Claude API estimates whether it fits in the space left in the context window, and a fetch judged too big can come back from the web fetch tool as a `content_too_large` error. Fetches that Claude makes through dynamic filtering (code-based filtering of fetched content, available from `web_fetch_20260209` onward) are not subject to this estimate.